Only one of three tested download failures in claude-agent-sdk-python leads to retries: a genuine transient failure, simulated by making a stub `curl` exit with `CURL_EXIT=22`, runs through 3 attempts. A missing `curl`, produced by emptying `PATH`, ends after a single attempt. A body that is an HTML error page or is empty gets rejected by the body check and is not retried. The repository's verify skill lists these as the flows to drive for `download_cli.py`.